If a refresh response takes three seconds to come back, those three seconds don't extend the expiry times that you store for the new tokens. In Linked billing, a Claude Platform OAuth beta feature that gives each customer their own OAuth tokens, the clock starts when your app sends the refresh. Record that time first, then add the two lifetimes that the response returns. The customer's new access token expires at send time plus `expires_in`. The new refresh token expires at send time plus `refresh_token_expires_in`.